Lucía watched a colleague manage several Claude Code tasks from one terminal screen and tried the same command on her own laptop. She got a number, a list of the helper agents she had configured, and then her shell prompt again.

She was expecting agent view, the research preview screen for dispatching and watching background sessions. When `claude agents` prints a count followed by the configured subagents and then exits, agent view is unavailable in that environment. The first step is to install the latest version and try again:

```bash
claude update
claude agents
```

If agent view still doesn't open after updating, it may have been turned off. Lucía should look for the `disableAgentView` setting set to `true` or the `CLAUDE_CODE_DISABLE_AGENT_VIEW` environment variable. Administrators can also enforce this through managed settings, so the switch may not be one she set herself.